**Sending the API key and version when requesting a usage report**

Where does the key go when you request an organization's Messages API usage from `api.anthropic.com`? It follows the word `Bearer` in an `Authorization` header, read here from the `ANTHROPIC_API_KEY` environment variable. A second header names the API version as a date.

```bash
curl -G https://api.anthropic.com/v1/organizations/usage_report/messages \
    -H 'anthropic-version: 2026-10-21' \
    -H "Authorization: Bearer $ANTHROPIC_API_KEY" \
    -d 'starting_at=2024-10-30T23:58:27.427722Z'
```

This is how curl authenticates to the Claude API's Get Messages Usage Report endpoint. It is a legacy endpoint, and the Usage and Cost Analytics API (`GET /v1/organizations/analytics/usage`) is the replacement for new builds.